Sabra Williams, IT Manager at the United Way of Greater Philadelphia and Southern New Jersey, said that Grant Guardian saved her organization significant time and money. Grant Guardian is the Patrick J. McGovern Foundation's financial due diligence tool built on Claude. By her account, the organization had relied on volunteers and consultants because its internal team couldn't manage the portfolio's entire workload alone, and the tool let the team handle it quickly itself.